**Q: Once the "Ship Your First Managed Agent" build has sub-agents, do their custom tool calls need a separate handler? I assumed they would run somewhere else.**

They need no separate treatment. In this workshop from Anthropic's anthropics/cwc-workshops repository, custom tools run on the local machine, in the function `handle_tool()`. When a sub-agent calls a custom tool, the call arrives on the session stream, with the field `session_thread_id` set. The workshop's `AGENTS.md` tells the coding agent what to do with such a call: "answer it like any other."

The situation arises with Part 2, which adds the Claude Managed Agents multiagent feature: an incident commander with an investigator for each on-call page, working in parallel threads.